Before the first request goes to Claude in Microsoft Foundry, customers subject to HIPAA or data retention requirements need to check them against the offering's data handling rules. The contractual side is set as follows: safety and data commitments come from Anthropic, whose role toward Microsoft is independent processor. The terms that bind a customer reaching Claude through Foundry are Anthropic's data use terms, found at https://www.anthropic.com/legal.